**Are Inference hooks denials summarized into one event, or is each block logged separately?**

*I remember the circuit breaker producing one entry per trip and figured denials were batched in some similar way.*

They aren't batched. Every denial from your AI security server (the HTTPS service that returns allow or deny verdicts for Inference hooks on Claude Enterprise) is recorded as a compliance activity of type `inference_hooks_request_denied`, and you find these in the Activity Feed. Each one carries the `reference_id` your server returned.

The breaker uses a different type, `inference_hooks_circuit_breaker_tripped`, recorded once for each trip. While the breaker is tripped, Anthropic stops contacting your server and records no per-request Inference hooks activities, so expect no denial activities during that window.